To budget storage for a podcast show-notes writer, a developer needs three answers: how much disk each agent conversation takes, whether it vanishes with the pod, and what releases it.

On Kubernetes, self-hosted Claude Managed Agents gives every session a volume mounted at `/workspace`, sized at 10 GiB under the chart's defaults. The pod can go away without taking the volume along, which is how the session's next message still sees its files.

The dispatcher, the component that gives each session its sandbox pod, frees volumes on these usual timelines:

- **Archived session:** within about 5 minutes. Archive after the session's turn ends.
- **Session ended by an error:** within about 5 minutes.
- **Deleted session:** within 20 minutes.

For the show-notes product, archiving a session once the notes are delivered is the way to free that one volume.